**Life cycle of one saved fact in the Claude memory tool**

Suppose a writing assistant on `claude-opus-5-6` learns on Monday that an author wants short chapter titles. This page follows that preference through the memory tool, which gives Claude 4 and later models files that persist across conversations.

**Stage 1: saving.** As it works, Claude stores what it learns in files under `/memories`. It cannot touch storage directly, because the tool is client-side: Claude requests the operation, and the application executes it.

**Stage 2: placement.** The application's handler, the code that runs memory requests, treats `/memories` as a prefix and maps it onto real storage. Here that is a per-user directory, though keys in a database would serve as well. For security, the handler restricts every operation to `/memories`, a safeguard called path traversal protection.

**Stage 3: waiting.** Between conversations the preference exists only in the application's infrastructure, so the developer controls its retention. The tool is eligible for ZDR (zero data retention), with restrictions that apply to Covered Models.

**Stage 4: return.** On Thursday the author opens a new conversation. The preference is reachable if the handler serves the same store and the request sends the same `tools` entry as before:

```json
{"type": "memory_20250818", "name": "memory"}
```

The author does not have to mention memory. With the tool enabled, `claude-opus-5-6` checks the memory directory automatically before starting the task and reads saved files back to continue earlier work.

**Stage 5: change or removal.** If the author's taste shifts, Claude can ask to update the file or delete it. Those two, together with create and read, make up the four kinds of file operation, and the application performs each one.